**Why a regex that removes old reminder tags causes trouble**

Cleaning reminder tags out of earlier user turns looks harmless, but Claude produced its thinking while those tags were present. With preserved thinking, the Claude API verifies that everything before a replayed `thinking` block is still the same, so the removal is an edit. Adding a text block to a user turn that was already sent is an edit in the other direction. Removals and insertions carry the kinds `blocks_removed` and `blocks_inserted`, under the pattern names `reminder_stripped`, `history_block_stripped` and `block_inserted`.